**Q: Funny thing happened. I renamed my Claude Code session and it came back with two extra words stuck on the end, plus a notice. I didn't type those words. Is something broken?**

Nothing is broken. The name you chose was already in use by another live session on the same machine. Claude Code 2.1.232 (August 13, 2026) made interactive sessions on one machine keep unique names. When you start a session with a name that another live session holds, or rename a session to such a name, Claude Code gives yours a variant in the form `name-word-word` and tells you that it did so. To keep a plain name, choose one that no other live session on that machine is using.